**Q: I run a little shop and I'm new to all this. We pay for Canva Pro. Someone told me that with Claude's small-business plugin I'd still have to open Canva and do part of the design myself. Is that true?**

That's true. In the canva-creator skill of Anthropic's small-business plugin, asset generation for Canva Pro and Teams users is described as semi-manual.

The work is split. Claude creates the design shell and populates whatever the Canva API allows. You then apply the brand-specific edits in Canva and give Claude the design ID, the identifier for that design, so that it can be exported. Autofill, which fills a brand template's variable fields through the API, is listed in the skill's reference as available only on Canva Enterprise.